Converting balances to USD at the month-end rate, matching entries approximately by amount and reference, classifying differences, and drafting an entry for each true break can all be requested in one message. For a March close in Claude Cowork, with the subledger files in the working folder, the sample prompt reads:

```
Reconcile the March intercompany balances across both subledgers. Normalize FX to USD at the month-end rate, fuzzy-match by amount and reference, and sort the differences into timing, rounding, and true breaks. For every true break, draft the journal entry with Dr/Cr, memo, and support reference, and write the recon workbook to this folder.
```